A security engineer operates his company's own identity provider. To let internal services reach the Claude API, he first tries to accept any token addressed to the right audience, then any token whose issuer is his provider. Neither condition is enough.

He is filling in the `match` parameter of a federation rule, sent to the beta endpoint `POST /v1/organizations/federation_rules`. `match` holds the conditions the verified JWT must satisfy, and it must include at least one of `subject_prefix`, `claims` or `condition`. A `subject_prefix` that is only a wildcard, like `*`, does not count. `audience` alone is not sufficient, and neither is an `iss` entry in `claims` that equals the issuer's own `issuer_url`.

He can keep `audience` and add a real `subject_prefix`, another claim or a `condition` beside it. All populated matcher fields must pass for the rule to apply, so each added field narrows access.